**`"enabled": true` for an optional browser member**

`"enabled": true` under a member's key in `configs` turns on one of the four optional members of the Claude API's browser use tool: `file_upload`, `javascript_exec`, `read_console` or `read_network`. Each is switched on by its own key. Do it only if both conditions are met: your executor, the code that runs Claude's calls, implements the member, and the task needs it.

```json
{
  "type": "browser_toolset_20260801",
  "configs": { "read_console": { "enabled": true } }
}
```